An answer from a possibly less capable model is often what an app can get once its first-choice Claude model has declined. Looping on the first model rarely helps, because the same request usually meets the same refusal there. Safeguards differ from model to model, so the identical request sent elsewhere can usually be answered. On the Claude API, this switch to another model after a refusal is called fallback.